**Q: I figured growth-pulse would check with me before pulling my sales data, and would always find something urgent to flag. Is that how it's set up?**

Neither is the case. The growth-pulse skill in Anthropic's Small Business plugin, which reports on whether a business's growth engine is working, tells Claude not to ask permission before pulling data. Its reasoning is short: "The skill was invoked. Run it." A separate rule tells Claude not to manufacture urgency. If growth is steady, the pulse should read as steady, so a calm period is supposed to produce a calm report.